A freelance developer named Tomas is wiring phone calls into a sales tool for a small furniture wholesaler. He has just obtained the credential that lets his app act on Zoom, and he is about to store it in the browser code next to the dialer.

The Zoom plugin for Claude, a partner-built plugin in Anthropic's knowledge-work-plugins repository, places it elsewhere. Its phone skill describes a Zoom Phone architecture in which the CRM web app, the browser-side application that bridges events and holds UI state, connects to a backend API layer. The link between them is labeled "OAuth token on server only." Tomas therefore keeps the OAuth token in his backend, and the CRM web app talks to that backend, which is the layer that connects to the Zoom Phone REST APIs.